**Q: I've checked timing, edits and block counts, and I still can't see why my prompt cache reads dropped. Can the API just tell me what changed?**

On the Claude API it can, through cache diagnostics. Use them when `cache_read_input_tokens`, the count in `usage` of tokens read from the cache, falls for no reason you can find. On every request, add a `diagnostics` field with the id of the previous response, or null on the first turn. In Python, where `previous_response` is the response from the prior turn:

```python
diagnostics={"previous_message_id": previous_response.id}
```

The response then says what changed since the previous request: the model, the system prompt, the tools or the messages.